Every new semester, a clinic director hands incoming law students a long procedures document, and every semester their questions show that they only skimmed it. He wants the material to reach them some other way.

The legal-clinic plugin in Anthropic's claude-for-legal repository uses that document as teaching material. During the plugin's one-time setup, the `cold-start-interview` skill has Claude ask the supervising professor for the clinic handbook or procedures doc, described as "Whatever you give students on day one." Claude is told to draw four things from it: clinic procedures, case management conventions, student expectations and ethical reminders. The onboarding command `/ramp` then teaches them, "so students get a guided walkthrough instead of a PDF they skim."

The director supplies the handbook in Part 4 of `/legal-clinic:cold-start-interview`, and students run `/legal-clinic:ramp` at the start of each semester.